A designer is choosing what to call his new demo for the anthropics/claude-code-playground repository. His first idea puts the word "Claude" in the title, and his second borrows the name of a well-known third-party app. He also notices that the demo will sit inside a directory called `claude-code/` and wonders whether that is already a problem.

The pre-flight checklist in `_template/PREFLIGHT.md` rules out both ideas. An entry's own name and its folder name must contain no Anthropic trademark, such as "Claude", and no third-party trademark or product name.

The parent directory is fine. Fixed parent directories, such as `claude-code/` or the model folder under `launch-demos/`, do not count toward the rule, which applies to the names the contributor picks. He settles on a descriptive name free of trademarks and uses it for both the entry and its folder.